**We had a traffic spike well past our Priority Tier capacity. I assumed the overflow is still covered by the commitment. How does it show up in analytics?**

The commitment doesn't cover it. Requests beyond your organization's committed Priority Tier capacity are served at the standard tier and priced at the standard tier, and the Usage and Cost Analytics API (beta) reflects that.

Only requests served under the commitment carry `service_tier: "priority"` on `GET /v1/organizations/analytics/usage` and contribute zero token cost to `amount` and `list_amount` on `GET /v1/organizations/analytics/cost`. The overflow has standard-tier token cost. To see how traffic divided during the spike, group either endpoint by `service_tier` over that date range. The commitment fee itself is billed separately and isn't in this data.